**`claude_project_id` is opaque**

`claude_project_id`, the path parameter that identifies a project in the Claude Admin API's beta project tag requests, is to be treated as an opaque string. Code passes it along exactly as it has it, without reading meaning into its contents or editing it. It appears in both project-level paths under `https://api.anthropic.com/v1/organizations/apps`:

```
GET /projects/{claude_project_id}/tags
POST /projects/{claude_project_id}/tags
```